**Q: Our firm has only some of its tools hooked up. How does the portfolio-rebalance-review skill in Claude for Financial Advisors deal with missing connections at the start?**

The skill in Anthropic's plugin tells Claude to name, at the start of the review, the systems it will pull from and the relevant ones that aren't connected. "Not connected" means systems that Claude looked for and found no tools for, never the ones the advisor says aren't connected. Claude adds a one-line offer to connect one. The offer never blocks the review: Claude makes it and carries on with the best pass that the connected systems allow. If the advisor has already said they don't have a given provider, Claude is told not to raise it again.